**Q: I'm new to Couchbase and can't decide how to split my data into documents. Is there anything in the Couchbase plugin for Claude that helps with that kind of decision?**

The `couchbase-data-modeling` skill is built for it. According to the plugin's listing in the Claude marketplace, the skill does three things for Couchbase: it designs document models, chooses document boundaries and picks access patterns. Your question about how to split data into documents is the document-boundary part. The listing says this work is grounded in real cluster data via the MCP server, the plugin component that connects to a live Couchbase cluster. The skill's description says to use it whenever the user asks about a document model.